A board-game café chain has a staff helper that reuses one large cached prompt of menus and house procedures. The developer plans to move from Claude Fable 5.2 to Claude Opus 5.6 and assumes that reading from the prompt cache will get 50% cheaper, as input tokens do.

It won't, because the cache read rate varies by model. The standard rate is 10% of the base input price. Claude Opus 5.6, Opus 5.5, Sonnet 5.6, and Sonnet 5.5 charge 5%. Claude Fable 5.2, Mythos 5.2, Fable 5.1, and Mythos 5.1 charge 2.5%.

So a cache read on Claude Fable 5.2 is 2.5% of $8, or $0.20 per million tokens, and on Claude Opus 5.6 it is 5% of $4, also $0.20. Claude Sonnet 5.6 works out to 5% of $2, or $0.10. Each model's figure has to be calculated from its own percentage.